`invoke_model` on the `boto3` `bedrock-runtime` client sends a request to a Claude model finetuned on Amazon Bedrock. In the August 2024 Claude Cookbook tutorial for Claude 3 Haiku, `modelId` is the ARN of the Provisioned Throughput that hosts the model, and `body` is the JSON request string. The response body is read, decoded as UTF-8 and parsed, and the reply text sits at `["content"][0]["text"]`.

```python
bedrock_runtime = boto3.client(service_name="bedrock-runtime")
provisioned_throughput_arn = "YOUR_PROVISIONED_THROUGHPUT_ARN"

response = bedrock_runtime.invoke_model(modelId=provisioned_throughput_arn, body=body)
body = json.loads(response["body"].read().decode("utf-8"))
print(body["content"][0]["text"])
```